Years ago, a snowplow-dispatch tool got a line that strips the key header from its Claude API requests so that only the authentication token went out. Its host defines both `ANTHROPIC_API_KEY` and `ANTHROPIC_AUTH_TOKEN`. After the upgrade the calls authenticate with the key.

In the Python, TypeScript, Go, PHP, and Ruby SDKs for API version `2026-10-21`, the line that removed `X-Api-Key` should be deleted. Rewriting it to remove `Authorization` would take the token away, because keys and tokens share that header.

What matters now is that the client's one credential is the token. The environment won't deliver that on this host: with nothing passed in code and both variables set, the client uses the key. Passing the token explicitly settles it, as in Python:

```python
client = Anthropic(auth_token=token)
```